Era Context, a personal finance plugin for Claude, is described in its Claude marketplace listing as "a secure place to manage your finances." The listing names four things that a user can do with it: set up automations, fix overspending, figure out a portfolio, or tell Claude a goal and "get your full financial life in context." These descriptions, including the word "secure", are the listing's own claims about the plugin.